**Q: I'm new to Anthropic's claude-for-legal litigation plugin. My draft came back reading really well, but it has bracketed tags scattered through it. What are those, and can I ignore them?**

Don't ignore them. The `litigation-legal` plugin places three inline markers in skill outputs and drafts:

- `[CITE: ...]` for a legal authority to fill or confirm
- `[VERIFY: ...]` for a fact not yet confirmed to source
- `[SME VERIFY: ...]` for a judgment needing review by a subject-matter expert, meaning a licensed attorney qualified in the relevant jurisdiction or area

The plugin's README says of them: "They are not disclaimers — they are action items." A draft or triage that still has unresolved markers is not final, regardless of how polished it reads.